**Q: On Google Cloud (the Anthropic managed option), how do I retrieve a Claude environment, and where does my workspace ID go? On AWS I passed it as a header.**

In the Google Cloud (Anthropic managed) example for the Claude API's beta Get Environment endpoint, the workspace ID is part of the URL path, together with the project:

```bash
curl https://claude.googleapis.com/v1/projects/$ANTHROPIC_GOOGLE_CLOUD_PROJECT/locations/global/workspaces/$ANTHROPIC_GOOGLE_CLOUD_WORKSPACE_ID/invoke/v1/environments/$ENVIRONMENT_ID \
    -H 'anthropic-version: 2026-10-21' \
    -H 'anthropic-beta: managed-agents-2026-04-01' \
    -H "Authorization: Bearer $(gcloud auth application-default print-access-token)"
```

The path names the project, the location `global` and the workspace, then `invoke`, followed by the usual `/v1/environments/$ENVIRONMENT_ID`. Authentication is a bearer token printed by `gcloud auth application-default print-access-token`. This call sends no `anthropic-workspace-id` header, unlike the Claude Platform on AWS example.